**Does Claude get a heads-up before context editing wipes tool results?**

That depends on the model. Context editing is a beta feature that can clear old tool results out of a conversation. Claude Sonnet 5.5 receives a warning before the clearing happens. Claude Sonnet 5.6 receives no warning.

For an agent moving from Claude Sonnet 5.5 to Claude Sonnet 5.6, this matters if the agent counted on that warning as its cue to preserve information. Nothing fails at the API level, so the change is easy to miss. Check that your agent on Claude Sonnet 5.6 saves the tool results it needs in time, before context editing removes them.